Twelve numbered ideas from Claude are on Hana's screen, all candidates for one part of her design doc on a mobile app redesign. Some overlap, and she wants a quick way to trim them.

This is the Curation step of the doc-coauthoring skill, Anthropic's document-writing workflow for Claude in the anthropics/skills GitHub repository. After brainstorming, the skill tells Claude to ask which points should be kept, removed or combined, and to show example replies:

- "Keep 1,4,7,9"
- "Remove 3 (duplicates 1)"
- "Remove 6 (audience already knows this)"
- "Combine 11 and 12"

The skill also has Claude request brief justifications, like the notes in parentheses above. Their purpose is to help Claude learn the user's priorities for the next sections. When Hana adds a few words on why she cuts an item, she gives Claude information to use on later parts of the doc.